**Getting `TodoWrite` instead of the Task tools**

A TypeScript Agent SDK session that has task tracking receives one of two toolsets. The standard one is `TaskCreate`, `TaskGet`, `TaskUpdate` and `TaskList`. The alternative is the single `TodoWrite` tool, which Claude Code provides in place of those four when you set `CLAUDE_CODE_ENABLE_TASKS` to `0`:

```bash
CLAUDE_CODE_ENABLE_TASKS=0
```

Either toolset depends on task tracking being available for the model. As of Claude Code v2.1.268, bundled from SDK v0.3.268, models other than Claude Opus 4.7, Claude Sonnet 4.6, Claude Haiku 4.5 and earlier ones need an opt-in.